Consider a JWT whose subject is right but whose audience differs from the one its rule expects. Anthropic rejects it, because passing some checks does not make up for failing another. That is how the matchers of a federation rule work in Workload Identity Federation for the Claude API: `subject_prefix`, exact `audience`, exact-value `claims`, and a CEL (Common Expression Language) `condition` may be mixed, but all configured ones must succeed. A rule with only `audience` is incomplete, since `subject_prefix`, `claims`, or `condition` must be present.